A product manager has three prototypes of the same signup flow: one made in Lovable, one made in v0, and one available as a Vercel preview from an engineer. He would like to gather comments on all three in the same way and wonders whether a feedback plugin for Claude is limited to things made in Claude. For dot., a plugin in the Claude marketplace, the listing says it is not. Its stated coverage reads: "Works with Claude artifacts, Vercel previews, Lovable, v0, or any URL." All three of his prototypes are on that list, and the final item, any URL, extends it to other pages that have a web address. On a dot. review link, reviewers click anywhere on the page to leave pinned comments.